# Energy Aspects in the Claude marketplace

Energy Aspects is a plugin in the Claude marketplace, listed at claude.com/marketplace/plugins/energy-aspects. Its purpose is stated in one line on the listing: "Access Energy Aspects' energy market research and data." The page carries an "Add to Claude" link.

The plugin takes its name from the company whose material it serves. The listing describes Energy Aspects as an independent research firm, and it says that traders, investors, and energy professionals worldwide trust the firm. That characterization is the listing's own claim.

Through the plugin, AI agents get direct access to what the listing calls "expert energy market intelligence." In practice this means research reports, real-time commentary from analysts, and timeseries data, which are series of values recorded over time. The markets covered are oil, gas, power, and related markets.

The listing also refers to the plugin as a connector, and it names three content types that the connector draws on. The first is the firm's in-depth research publications, which contain analysis and forecasts. The second is EA Live posts, in which analysts give intraday market commentary, meaning commentary issued during the course of the day. The third is a library of quantitative timeseries.

These three types line up with the three kinds of access named above. Research reports correspond to the publications, real-time analyst commentary corresponds to EA Live, and timeseries data corresponds to the quantitative library.